**Customer-billed Claude API requests refused after a failed scope change**

Requests billed to a customer can be refused even though that customer was linked a moment earlier. One cause in Linked billing, a beta feature of Claude Platform, is an interrupted change of OAuth scopes. Don't assume that the old connection survived the failure, because it may already be over, and billing to the customer resumes only with a successful new exchange. The sign to look for is a 5xx response from the code exchange for the new scopes.